**Keeping client credentials tied to one authorization server**

An MCP client that holds credentials from one authorization server may later connect to a Model Context Protocol server that trusts a different one. Those credentials must not be used there, since they belong only to the authorization server that issued them. Clients are therefore required to key stored credentials by `issuer`. The rule concerns a client ID, and credentials where needed, arranged ahead of time and either shipped in the client or typed in by the user. That approach is called pre-registration.